A personal productivity app lets each user connect their own Slack workspace. Its Go backend already has an agent that knows the Slack tool service's address, and Alice's login is stored on the platform. The remaining question is how to make this particular run act with Alice's login.

Claude Managed Agents (the `client.Beta` namespace in the Go SDK) joins them at session creation. A vault holds credentials for MCP servers, the external tool services an agent declares. The session receives those credentials through `VaultIDs` in `anthropic.BetaSessionNewParams`, set alongside `Agent` and `EnvironmentID`:

```go
session, err := client.Beta.Sessions.New(ctx, anthropic.BetaSessionNewParams{
    Agent: anthropic.BetaSessionNewParamsAgentUnion{
        OfString: anthropic.String(agent.ID),
    },
    EnvironmentID: environment.ID,
    VaultIDs:      []string{vault.ID},
})
if err != nil {
    panic(err)
}
```

In this call, `vault` is Alice's vault. Since `VaultIDs` is a slice of strings, a session can attach a single vault or several of them.